Build and test first, write code afterward: that order is possible for agents on Claude Platform. A developer can create an agent, adjust its settings and try it in a test session with no program written yet, then run it from code through the API after it works as expected. The tool for the early, code-free stage is the visual agent builder in the Claude Console, a beta interface for Claude Managed Agents.